Buyers chatting with a procurement agent can type new constraints while it compares supplier quotes. To rein in long runs, the developer plans to append "tokens remaining" after each tool result.

In interactive Claude Sonnet 5.5 sessions where users can type mid-turn, a home-made token or budget countdown after tool results should be left out. The model is trained to resist prompt injection, meaning malicious instructions arriving through tool results. Text placed there on every call can lead it to treat a buyer's genuine message as injected, then ignore it or ask for confirmation.

Task budgets, a beta feature, add a similar countdown, and they haven't been seen to cause this misread. If Claude Sonnet 5.5 does misread a user message while a task budget is set, try running the session without one.